**Claim by claim: what Anthropic's federation rule reads in a Google identity token**

Under Workload Identity Federation (WIF), a Google Cloud workload presents a Google-signed identity token and receives a Claude API access token if a federation rule matches it. A claim is one named value in the token's payload. The table lists the claims that the rule's `match` block covers for a Google service account.

| Claim | Meaning | Where the rule pins it |
|---|---|---|
| `aud` | Intended recipient, `https://api.anthropic.com` | `match.audience` |
| `sub` | Service account's numeric unique ID | `match.claims.sub` |
| `email` | Service account's readable address | `match.claims.email` |

**`aud`** reflects what the workload asked for: the `audience` sent to the metadata server or, in Python, the audience argument of `google.oauth2.id_token.fetch_id_token`. Request `https://api.anthropic.com` and put the same value in the rule.

**`sub`** is a number that Google never assigns twice. An email address can come back: someone may delete a service account, and a new one may later be created under the same address. A rule that pins `sub` beside `email` is protected in that case. Look the number up with gcloud and store it as a string, such as `"104892101234567890123"`:

```bash
gcloud iam service-accounts describe inference-worker@my-project.iam.gserviceaccount.com --format='value(uniqueId)'
```

Match the full ID exactly. Never use `subject_prefix` for Google tokens, because a trailing `*` matches arbitrary service accounts across every Google Cloud project.

**`email`** is the claim that goes missing. The metadata server request needs `format=full` for the token to carry it, and its absence is the leading Google Cloud-side cause of failed exchanges:

```text
GET http://metadata.google.internal/computeMetadata/v1/instance/service-accounts/default/identity?audience=https://api.anthropic.com&format=full
Metadata-Flavor: Google
```